A language-tutoring app keeps one set of persistent notes per learner. During lessons the agent should record new mistakes, and during quizzes it should draw its questions from past ones. The developer has been rewriting the notes' general description before each kind of session.

Claude Managed Agents has a field for this. When a memory store (beta; a persistent collection of text documents) is attached in a session's `resources`, the optional `instructions` field carries guidance specific to that session. The agent sees it alongside the store's `name` and `description`, so the description can stay fixed while the guidance changes. The cap is 4,096 characters.

A quiz session's resource entry in Python could look like this:

```python
{
    "type": "memory_store",
    "memory_store_id": store.id,
    "instructions": "Build quiz questions from the recorded mistakes.",
}
```